**A 403 while disabling a federation rule for a workspace**

When a DELETE to `/v1/organizations/federation_rules/{federation_rule_id}/workspaces/{workspace_id}` comes back with HTTP status 403, a client can inspect `error.details.error_code` in the response body. The value `sandbox_egress_restricted` may appear there. Error handling should also cover the general HTTP errors, since any method can return those. This 403 code belongs to the errors of the Claude API's beta Remove Federation Rule Workspace endpoint for workload identity federation rules.